**How many tools does Fundraise Up for Organizations have, and which ones search?**

The Claude marketplace listing for Fundraise Up for Organizations names 24 tools. Of these, 21 have names that begin with `get_`, for example `get_donation`, `get_supporters` and `get_insights_retention`. The other three are search tools, and their names point to campaigns, designations and subaccounts:

```
search_campaigns
search_designations
search_subaccounts
```

Campaigns appear under both prefixes, since the list has `get_campaign` as well as `search_campaigns`. No tool on the list starts with any prefix other than `get_` or `search_`.